"Tool-agnostic" is the word that the legal plugin's CONNECTORS.md, in Anthropic's knowledge-work-plugins repository, applies to plugins. It means that a plugin describes its workflows in terms of categories, such as cloud storage, chat or office suite, rather than specific products. Particular MCP servers do come pre-configured in the `.mcp.json` file, but the document states that any MCP server in the same category works.